To tell which memory tools change memory and which only look at it in Claude Managed Agents on Amazon Bedrock, split the seven tools into a group of four and a group of three. Writing is done by four tools, whose identifiers are `memory_write`, `memory_str_replace`, `memory_append` and `memory_delete`. Reading is done by the remaining three, identified as `memory_list`, `memory_read` and `memory_search`.